# Report Template: The Edit Ledger for a Preserved-Thinking Audit

An integration on a Claude API model with preserved thinking (Claude Fable 5.2 or Claude Mythos 5.1, for example) invalidates later `thinking` blocks whenever it changes something already sent: the system prompt, the tools or an earlier message. An audit lists each such edit as one ledger row with four entries.

- **Cause:** the `pattern`, in the API's own words.
- **Site:** where in the code the edit is made.
- **Traffic class:** which kind of traffic passes through that site.
- **Intent:** deliberate or accidental.

Sample rows, with the cause left to be filled in from the audit:

| Edit | Site | Traffic class | Intent | Action |
|---|---|---|---|---|
| Unneeded timestamp in the system prompt | Prompt builder | All chats | Accidental | Remove |
| Plugin landing inline on request 2 | Tool loader | Plugin sessions | Accidental | Remove |
| Compaction the product relies on | History manager | Long sessions | Deliberate | Append-only form, or measure |

A user-invoked reset that starts a new conversation also counts as deliberate.

**How intent sets the action.** Accidental edits are deleted outright. A deliberate edit is swapped for its append-only form, meaning a version that adds to the conversation without altering what was sent earlier. If no such form exists yet, the team measures the edit and then decides what to do with it.

**How far to trust a row.** A row drawn from a client-side comparison of requests can be a false alarm, since the API tolerates some differences. The ledger can also lack rows, because the comparison sees neither the media bytes behind a URL nor request parts missing from the capture. The API's response is the sole ground truth.